# Append-only, and what follows from it

A message thread is the Claude Messages API's short-term, server-side record of a conversation (beta, header `message-threads-2026-08-12`). The record only grows. Each continue request adds messages after the latest response, and none can reach back to alter what is there. Two ordinary techniques are affected: managing prompt cache breakpoints and compacting history.

**Breakpoints.** A `cache_control` breakpoint marks a position for prompt caching. On a thread, a breakpoint that has been sent is permanent, neither movable nor removable. The allowance is also small. Any request that has `thread` may carry four breakpoints, and a top-level `cache_control` occupies one of the four. Breakpoints that the create request set on `system` and `tools` count once more on every continue request, where those fields do not appear. With one on `system`, one on `tools` and the top-level field, a continue request therefore starts at three. A fifth breakpoint is refused with a 400 `thread_unsupported_request`.

A replay, meaning the full conversation resent in a new create request, is the moment to tidy up. Developers who mark message blocks by hand remove the marks from earlier messages and leave one on the final block.

**Compaction.** Replacing old turns with a summary is an edit, so an existing thread cannot do it. The application writes the summary in its own code and opens a new thread, sending the summary as an ordinary message along with `system` and `tools`. Abridged to those fields, with placeholders:

```json
{
  "thread": {"type": "create"},
  "system": "<same system prompt>",
  "tools": ["<same tool definitions>"],
  "messages": [{"role": "user", "content": "<summary and next request>"}]
}
```